**Reinstalling the Excel demo's Python packages**

When the Python dependencies of the Excel demo agent in anthropics/claude-agent-sdk-demos need to be installed again, the order of commands is activation, then installation. From the `excel-demo/agent` folder, a developer turns on the `.venv` virtual environment and then points pip at the dependency list:

```bash
source .venv/bin/activate
pip install -r requirements.txt
```

The list that pip reads in that second line is the folder's `requirements.txt`.